**Q: Replacing only the interception CA on the Claude Code self-hosted Agent Proxy. Which files from the CA script do I take?**

Take two: the new `interception-ca.pem` and the new `interception-ca.crt`. Use nothing else from that run. The files `serving-ca.crt`, `tls.crt`, and `tls.key` are the set for replacing the serving certificate authority (CA) and the listener certificate.

The conditions for replacing either CA apply. Add the new CA beside the old one on every runner and check its fingerprint. Replace running runners, which interrupts their sessions, before you restart the proxy with the new files. Keep the old files until a session works through the proxy.